A workspace rate limit of type `input_tokens_per_minute` (which counts cache reads) or `input_tokens_per_minute_cache_aware` (which does not) operates alongside the organization's limit on the Claude API. It is not a substitute for that limit. After either type is set with the beta Set Workspace Rate Limits endpoint, the workspace is subject to its own limit and to the organization's limit at the same time.